**`withRawResponse()` and the request ID**

`withRawResponse()`, inserted between `messages()` and `create(params)`, makes the Anthropic Java SDK return a raw response: an `HttpResponseFor<Message>` from `com.anthropic.core.http`. That object has a `requestId()` method, which exposes the `request-id` response header as an `Optional<String>`. Include the ID whenever you report a request to Anthropic.

```java
import com.anthropic.core.http.HttpResponseFor;
import com.anthropic.models.messages.Message;
import java.util.Optional;

HttpResponseFor<Message> message = client.messages().withRawResponse().create(params);

Optional<String> requestId = message.requestId();
```